**Q: Is there anything from Anthropic that spells out what should and shouldn't go into a CLAUDE.md file?**

Yes. Anthropic's claude-plugins-official repository on GitHub contains the CLAUDE.md Management plugin (`claude-md-management`), a set of tools for maintaining CLAUDE.md files and keeping project memory current. One of those tools is the claude-md-improver skill, which audits CLAUDE.md files against the current state of the codebase. The skill has a reference file, `update-guidelines.md`, titled "CLAUDE.md Update Guidelines". It covers four things: what to add to a CLAUDE.md file, what to leave out, how to present a proposed change, and how to validate an update before finalizing it. Its path is:

```
plugins/claude-md-management/skills/claude-md-improver/references/update-guidelines.md
```